**Asking for schema-shaped JSON through the prompt alone**

To get machine-readable findings from a plain `query()` call, the April 22, 2026 Claude Cookbook vulnerability detection agent (Claude Agent SDK, Python) writes its schema straight into the instructions, next to the triage output:

```python
## Schema
{json.dumps(REPORT_SCHEMA, indent=2)}
## Triaged findings
{triaged_text}
```

The instructions demand every field, null for anything not applicable, and neither prose nor code fences around the JSON. Since that is a request made in text, a production pipeline should check the result using `jsonschema` and retry when the check fails. The f-string holding these instructions is `REPORT_PROMPT`.